**`expect` assertions in Claude Code mod tests**

`expect`, imported from the `claude-code/testing` module, checks a value inside a TypeScript test for a Claude Code mod. It comes with its own set of assertions, including `toBe`, `toEqual` and `toHaveLength`. The value under test goes inside `expect(...)`, and the assertion is chained after it. Adding `.not` in front of the assertion reverses the check, so the line passes only when the opposite holds.

```typescript
import { expect, test } from 'claude-code/testing'

// inside a test body
expect(answer.text).toBe('ok')
expect(answer.text).not.toBe('failed')
```